At a robotics lab, an engineer uses Claude Sonnet 5 both in Claude Code and through the Claude API. She has never configured how hard the model works, and a stubborn concurrency bug makes her wonder what she has been getting and what lies above it.

Claude Sonnet 5 defaults to `high` effort on the Claude API and in Claude Code. Effort controls how many tokens the model spends, and `high` suits complex reasoning, coding and agentic tasks where quality matters more than speed or cost. That covers her everyday work with no configuration.

Two levels sit above the default on Claude Sonnet 5. `xhigh` is for the hardest coding and agentic tasks, such as her bug. `max` is for tasks that require the absolute highest capability with no constraints on token spending. On the Messages API, she selects one in `output_config.effort`, for example `output_config={"effort": "xhigh"}` in Python.